A support lead notices that one thread in a Claude Managed Agents session wrote in an odd tone. She wants to see which agent was behind it, with what instructions and which model, and her team's spreadsheet of agent settings is out of date.

The beta List Session Threads endpoint (`GET /v1/sessions/{session_id}/threads`) shows this per thread. In Anthropic's example response, the thread has an `agent` object with `type: "agent"` and an `id` prefixed `agent_`. It contains `name`, `description`, `system`, `version`, `execution_identity`, `mcp_servers`, `skills`, `tools` and `model`. The example agent is named "Researcher", is at version 1 and has the execution identity `{"type": "service_account"}`. Its model object looks like this:

```json
"model": {
  "id": "claude-opus-5-5",
  "effort": {
    "type": "low"
  },
  "inference_geo": "inference_geo",
  "speed": "standard"
}
```

She reads `system` for the instructions and `model.id` for the model.